**Can I leave `//` comments in my Claude Code `settings.json` so I remember why I added each rule?**

No. Claude Code settings files are strict JSON, so a `//` comment is a syntax error, and so is a trailing comma after the last item in an object or list. Either mistake makes Claude Code report the file as a Settings Error the next time it starts. In an interactive session, that error appears as a dialog where you can fix the file with Claude's help, exit, or continue without the broken settings.

Once you've saved an edit, run `/status` inside Claude Code. Its `Setting sources` line lists the sources in use, which confirms that your file loaded.